**Can I put `0` in `limits.event_stream_idle_timeout` so that streams on self-hosted Claude Managed Agents never close? Zero means unlimited for some other limits.**

No. Settings such as `limits.max_streams_per_session` treat `0` as no limit, but `limits.event_stream_idle_timeout` (`CMA_LIMITS__EVENT_STREAM_IDLE_TIMEOUT`) must be greater than zero. It sets how long a client's event stream can go without an event before the server closes it, and the default is `10m`. To keep quiet streams open longer, give it a larger duration.

Check the key carefully while you edit, because a second setting has a similar name. `limits.stream_idle_timeout`, without the `event_` prefix, applies to a model call whose response delivers nothing, and it defaults to `5m`. Changing that one doesn't alter how long your clients' event streams stay open.